**Our commit hook only accepts authors from our own email domain. What do I change so commits from self-hosted Claude Managed Agents pass?**

Out of the box, an agent's commits carry the author name `Claude` and the address `noreply@anthropic.com`, which your hook would reject. The address comes from `git.commit_author_email` (`CMA_GIT__COMMIT_AUTHOR_EMAIL`), so give it a value on your domain, such as `agents@example.com`.

Don't change it alone. The email setting and `git.commit_author_name` (`CMA_GIT__COMMIT_AUTHOR_NAME`) are set together, so supply a name as well. Put both in the server's YAML settings file, then restart the servers and confirm that they started.